Field technicians at an elevator maintenance company often step away from the morning Zoom briefing to take a phone call. Their dispatcher wishes they could type something like "What were the main action items?" into the company's Windows app and get an answer.

Zoom's AI Query feature serves this need: users ask questions about meeting content and get AI-generated answers. In the Zoom Meeting SDK for Windows it is accessed through `IMeetingAICompanionQueryHelper`, which comes from `GetMeetingAICompanionQueryHelper()` on the `IMeetingAICompanionController`. The Zoom plugin in Anthropic's knowledge-work-plugins repository shows how the company's developer obtains it:

```cpp
IMeetingAICompanionController* aiCtrl = meetingService->GetMeetingAICompanionController();
if (!aiCtrl) return;

IMeetingAICompanionQueryHelper* queryHelper = 
    aiCtrl->GetMeetingAICompanionQueryHelper();
if (!queryHelper) return;
```

As with other AI Companion features, it must be enabled in Zoom account settings, starting it requires host privileges, and the meeting must be in progress (`MEETING_STATUS_INMEETING`).